To handle a Claude API response in Ruby as a sequence of events, request it as a stream delivered over SSE, short for Server-Sent Events. You iterate with `stream.each` and can inspect each event's `type`. The Anthropic Ruby SDK method that produces such a stream is `messages.stream` on the client.

```ruby
anthropic = Anthropic::Client.new
stream = anthropic.messages.stream(
  max_tokens: 1024,
  messages: [{role: "user", content: "Hello, Claude"}],
  model: Anthropic::Model::CLAUDE_OPUS_5_6
)
stream.each { |message| puts(message.type) }
```